Last week a car-rental startup tightened its GitHub ruleset so nobody can push straight to `main`. Since then, the job that deploys its booking agent finishes its changes and then gets its final push rejected.

What the job pushes is `claude-lock.json`, the lockfile in which `ant apply` (the `ant` CLI command, version 1.30.0 or later, that syncs Claude API resources with files) records resource IDs. Rules against direct pushes to the default branch keep that commit out. The next run then creates the new resources again, or refuses to apply if the earlier run also updated a resource.

The fix has two parts:

1. Add a GitHub App to the ruleset's bypass list.
2. In the workflow's `actions/checkout` step, set `token` to that app's installation token.

With both in place, the workflow can push the lockfile commit to the default branch.